**Q: When my request for a single RBAC role fails, where in the Claude API response do I find out which specific error it was?**

Read `error.details.error_code` in the response body. That field is where the Get RBAC Role endpoint (`GET /v1/organizations/rbac_roles/{rbac_role_id}`) puts its own error codes: `organization_type_not_supported` and `parent_organization_required`, both with HTTP status 400, and `rbac_role_not_found` with HTTP status 404.

Those three aren't the only possible failures. Like any method, Get RBAC Role can also return the Claude API's general HTTP errors, so your error handling needs a branch for failures outside that list. The endpoint is part of the RBAC Roles API, which serves Claude Enterprise organizations only.